After copying a settings file from a colleague, a contractor building a transcription tool for a language school prints his configuration to check it. The line for the Zoom key is not empty, but it shows a dollar sign, braces and the variable's own name. He wonders whether that counts as being set.

It does not count. The scribe skill of the partner-built Zoom plugin, kept in Anthropic's knowledge-work-plugins GitHub repository, carries this warning in its environment-variable reference: "Do not treat shell placeholders such as `${ZOOM_API_KEY}` as valid configured values." A shell placeholder is text that refers to a variable by name and was meant to be replaced with a value. `ZOOM_API_KEY` has to contain the actual Build-platform issuer key for the JWT `iss` claim. The contractor treats the variable as unconfigured and replaces the placeholder with the real key from the Zoom developer portal.